**ShellCheck isn't found in my Claude Code cloud session. What's the minimal fix?**

ShellCheck isn't among the tools pre-installed in cloud sessions, so install it with the cloud environment's setup script, the Bash script that runs when a new session starts and before Claude Code launches. Two lines are enough:

```bash
#!/bin/bash
apt update && apt install -y shellcheck
```

The first line marks the script as Bash, and the second updates the package lists and then installs `shellcheck`. Setup scripts run as root on Ubuntu 24.04, which is why `apt install` works as written. Enter the script in the environment's **Setup script** row and save it with **Add environment** or **Save changes**.